A high school chemistry teacher is a member of Function, the lab testing service, and she already uses Claude for lesson planning. One evening she wonders whether she can look over her own blood work and ask about it in the same place. She can, through the Function Health listing on the Claude marketplace, found at claude.com/marketplace/plugins/function. The listing sums itself up as "Lab test insights, health answers, nutrition plans." According to it, Function members can securely view their lab test results, put health questions, and receive nutrition plans. The features are described for Function members, which she is. To get started, she opens the listing page and selects Add to Claude, which opens in a new tab.